`await drain()` does not belong inside the HTTP handler that receives Claude Managed Agents webhooks for a self-hosted sandbox. Here `drain()` is your coroutine that empties the work queue and services each item, and the session run it serves outlives the webhook delivery timeout. The handler should acknowledge the delivery and leave the drain running as a background task, as in this Python example:

```python
asyncio.create_task(drain())  # background task, not awaited
return {"status": "accepted"}
```